Security teams whose organizations are on Claude Enterprise plans gained access to an additional model in Claude Security through a public beta that Anthropic announced on August 21, 2026. That model is Claude Mythos 5. The announcement described the availability as a public beta and named only Enterprise plans as the eligible account type.